**The Portfolio Drift Analysis template: purpose and layout**

Anthropic's Claude for Financial Advisors plugin, published in the GitHub repository anthropics/claude-for-financial-advisors, includes a skill called portfolio-rebalance-review. One of the skill's files, `templates/drift-analysis.md`, lays out a "Portfolio Drift Analysis" for a household, which compares what the household holds with a reference such as an investment policy statement (IPS) or an assigned model.

The header line carries a date, an advisor and a scope. The advisor's name goes in only as the advisor gave it; otherwise the bracket is left for the advisor to fill. The scope takes one of two values: analysis only, per advisor request, or full rebalance prep, in which case the draft rebalance plan, model mapping and rationale memo follow.

Six sections open the document, in this order:

1. Executive Summary
2. Data Note
3. Current Allocation
4. Drift vs. [Reference]
5. Risk & Scenario Analysis
6. Further reads

The last three drop out when they do not apply to the run.

The Executive Summary runs three or four sentences and is written for the advisor. It says where the household stands against its reference and picks out the one or two differences that matter most. Each difference is described as within or outside the reference, never as good or bad, and where there is no reference the wording is "no stated reference on file". The first sentence names the reference exactly as the drift table labels it. If a draft rebalance plan follows, a clause says so and names the sleeves (portions of the portfolio) that the plan addresses, with no further detail. The summary makes no suitability call and contains nothing the tables below it do not support.